Account `915198916910` is the `userIdentity.accountId` that AWS CloudTrail shows when Anthropic calls a customer-managed key used with Enterprise Frontier Safeguards (beta, Claude Platform). The same entries carry a `userIdentity.principalId` that ends in `:anthropic-cmek`. More generally, every call from outside your own team should come from the identity named on the setup page for your key's service. Any other caller is a reason to contact your Anthropic account team.